**Is it only me, or the whole organization?**

Whether a second member who can attest sees the same notice is a useful clue, since comments may have failed to load for one person or one stored comment may be failing for everyone. Along with that check, get in touch with your Anthropic account team and leave the attestation uncleared. These steps apply when the "comment that couldn't be loaded" message on the Security posture page in claude.ai is still there after reloading.